**Q: We pulled a sample of conversations for a test run. What must each Claude API call include so lost reasoning gets counted?**

Two things go on every request in the slice. Preserved thinking (on Claude Fable 5.2, Opus 5.5+ and Sonnet 5.5+, among others) checks that the conversation before each replayed `thinking` block is unchanged. To measure breaks, send the beta header and set the mismatch behavior explicitly:

```http
anthropic-beta: thinking-binding-controls-2026-08-01
```

```json
"thinking": {"type": "adaptive", "block_binding": {"prefix_mismatch_behavior": "drop_block"}}
```

Together they turn enforcement on for that request and add the report to the response, in the top-level `input_transformations` array. With `"drop_block"`, blocks that fail the check are removed instead of failing the request. The setting applies per request, so no call in the sample should omit either part.